**Q: Prompt caching in Claude Code: identical on every provider?**

On most providers, yes, but not on all of them. Prompt caching in Claude Code works the same way across most providers, and Amazon Bedrock is the exception: there, support varies by model.

You're on Amazon Bedrock if you use Claude models from the Amazon Bedrock model catalog and set `CLAUDE_CODE_USE_BEDROCK`. The Mantle endpoint (`CLAUDE_CODE_USE_MANTLE`) counts as Bedrock too. In that setup, confirm caching support for the particular Claude model you plan to run, and check again when you change models. Don't confuse Bedrock with Claude Platform on AWS (`CLAUDE_CODE_USE_ANTHROPIC_AWS`), a separate provider where you buy Claude through AWS Marketplace but call the Anthropic API.